A streamed Claude response ends with `stop_reason: "refusal"`, a fallback model was never tried, and the fallback interceptor is registered correctly. This can happen without any bug in your setup. The Anthropic SDK's built-in refusal-fallback middleware, which automatically resends declined `client.beta.messages` requests (`client.Beta.Messages` in C# and Go) to a fallback model, is allowed to hand a refusal back unretried when the request is streaming. Registration turns the middleware on but promises no retry for streams, whether or not another fallback model is waiting.